A systems administrator at a logistics firm keeps a spreadsheet of what each tool stores and where. For the AI assistant he has typed "everything stays in Azure", and he wants to confirm that before sharing the sheet.

The entry needs two rows. His firm runs Claude Desktop on third-party (3P), the mode that sends inference to a configured provider, against a Microsoft Foundry deployment with the Hosted on Azure option.

For such a deployment, Anthropic processes prompts and completions on Azure infrastructure and stores retained content there. Retained content includes content that Anthropic's safety systems flag for Anthropic to review.

Operational data is handled separately. It contains no prompts or completions, and it is stored on Anthropic's systems outside Azure. Safety classifier scores, identifiers, and usage and billing data are examples. This split describes Hosted on Azure only; Hosted on Anthropic sends prompts and completions to Anthropic's own infrastructure.